`type: "image"` is the content block type for referring to an uploaded image in a message built with the Anthropic Ruby SDK. It replaces `type: "document"`, the type used for uploads such as PDFs, while the `source` part stays the same and points at the ID issued by the Claude Files API.

```ruby
{ type: "image", source: { type: "file", file_id: file.id } }
```

The `file` variable holds the return value of `client.files.upload`, usable with no beta header on SDK 1.64.0 or later.